The engineer who wrote the export module is on vacation, and an account manager has just asked in Slack why a customer's export stopped retrying. Kofi, who covers the channel, would normally wait a week or ping the author on her holiday.

Claude Tag can answer from the code itself, provided an admin granted the GitHub repository to this channel. It clones the repository, reads the code, and posts the answer in the thread. Kofi writes:

```text
@Claude in acme/data-pipeline, how does the export retry logic decide when to give up? Name the files involved.
```

The last sentence matters. Asking Claude to name the files involved attaches proof to the answer, since anyone in the thread can open those files and check the explanation against the code. The author stays undisturbed, and the account manager gets a reply in the thread.